A meal-kit company puts all public routes behind one rate limiter. During a Sunday promotion, the limiter answered `429` to much of the incoming traffic for twenty minutes, including an alert from Anthropic about a storage bucket. The alert never showed up again.

That matches how organization webhooks, in beta on the Claude API, treat delivery. An attempt succeeds only when the endpoint returns a `2xx` status within 5 seconds. A `429`, any other non-`2xx` response, or silence counts as a failure. Anthropic retries a failed delivery a few times over the next few minutes and drops the event once every attempt has failed, so even a brief outage can lose events. Exempting the webhook route from the limiter helps. After such an incident, the team should also catch up by checking its keys, buckets, or user profiles directly.